**`cache_read_input_tokens` that falls short of the shared prefix**

`cache_read_input_tokens` counts the tokens a Claude API request was served from cache, and its companion `cache_creation_input_tokens` counts the tokens written to it. Both are in the response's `usage` object. Under automatic caching, writes on every request alongside reads that never span the full shared prefix form a known signature: the automatic breakpoint is landing after a tail unique to each request. Move the breakpoint by marking the last shared block explicitly.

```json
{"type": "text", "text": "<last shared block>", "cache_control": {"type": "ephemeral"}}
```